# Support thread: the first content block is sometimes not text

**Question.** My Python router sends the same prompts to Claude Haiku 4.5, Claude Sonnet 5 and Claude Opus 5 through the Messages API, never setting `thinking`. I read the answer with `response.content[0].text`. It works on Haiku 4.5, but on the other two the first block is sometimes a `thinking` block. Why only sometimes?

**Reply.** Your models have different defaults. Claude Haiku 4.5 (`claude-haiku-4-5-20251001`) thinks only when the request sets `thinking`, and its sole mode is legacy manual extended thinking (`type: enabled` with `budget_tokens`). Claude Opus 4.5, deprecated on Anthropic-operated platforms, and Claude Sonnet 4.5, retired except on Amazon Bedrock (`bedrock-runtime`), work the same way.

Claude Sonnet 5 (`claude-sonnet-5`) and Claude Opus 5 (`claude-opus-5`) use adaptive thinking when the parameter is omitted. In that mode Claude determines when and how much to think. When it thinks, `thinking` blocks can come before the `text` blocks. When a request doesn't need thinking, Claude can skip it, and the response has no `thinking` block. Index 0 therefore changes meaning between calls.

Select blocks by `type`:

```python
for block in response.content:
    match block.type:
        case "thinking":
            print("thinking:", block.thinking)
        case "text":
            print("text:", block.text)
```

**Follow-up.** Could I turn thinking off instead?

**Reply.** On these two models you can. `thinking={"type": "disabled"}` turns it off on Claude Sonnet 5, and on Claude Opus 5 at `high` effort or below. Claude Haiku 5.5 (`claude-haiku-5-5`) has the same effort condition. Keep the type-based loop anyway if the router may gain models: Claude Sonnet 5.5 (`claude-sonnet-5-5`) returns a 400 error for `disabled`, and always-on models such as Claude Opus 5.6 don't let you turn thinking off.